Two kinds of GitHub access are easy to confuse. A developer automating translation updates for an open-source map editor wants the project's files mounted for the agent and also wants it to use GitHub's MCP server, and she assumes that one setting authorizes both.

Claude Managed Agents keeps them in separate places. The token for the mounted repository is `AuthorizationToken` on the repository resource. The GitHub MCP credential is held in a vault, a credential store that the session attaches through `VaultIDs`. In the Go SDK (beta namespace), both appear on one session:

```go
session, err := client.Beta.Sessions.New(ctx, anthropic.BetaSessionNewParams{
    Agent:         anthropic.BetaSessionNewParamsAgentUnion{OfString: anthropic.String(agent.ID)},
    EnvironmentID: environment.ID,
    VaultIDs:      []string{vault.ID}, // GitHub MCP credential
    Resources: []anthropic.BetaSessionNewParamsResourceUnion{{
        OfGitHubRepository: &anthropic.BetaManagedAgentsGitHubRepositoryResourceParams{
            URL:                "https://github.com/org/repo",
            MountPath:          anthropic.String("/workspace/repo"),
            AuthorizationToken: "ghp_your_github_token", // repository token
        },
    }},
})
```

The agent itself declares the MCP server by name and URL, without auth.